Three linked organizations sit under one Claude Enterprise parent, and a Compliance API integration must reach them all with one key. A key already made on the claude.ai API settings page covers a single organization and cannot be widened, since coverage is fixed at creation. The integration needs a new parent-organization Compliance Access Key, created under Centralized Management at admin.claude.com.